**Beyond one context window: the options Anthropic compared**

Some jobs hold more material than a Claude context window can take. The standard move is to cut the job into parts and give each part its own session or its own subagent. The subagent route uses multiagent orchestration in Claude Managed Agents: an orchestrator agent calls subagents, and the orchestrator and each subagent have separately configured models. Oversized work was one of just two situations where Anthropic found delegation ahead of a single model; the other was routine work with a long cost tail, seen on an easy slice of BrowseComp with earlier models.

Anthropic's internal defect-search benchmark supplied these comparisons:

| Configuration | Compared with | Score | Cost |
| --- | --- | --- | --- |
| Claude Opus 5.5 orchestrating Claude Sonnet 5.5 subagents | One Claude Opus 5.5 session per part, default effort | About the same | About a third less |
| Claude Fable 5.2 as the orchestrator | Claude Opus 5.5 as the orchestrator | About the same | 19% more |
| Claude Fable 5.2 alone, `low` to `high` | Claude Opus 5.5 alone at `high` | 1.6 to 5.9 points higher | 1.5 to 2.4 times |
| Claude Fable 5.2 alone at `low` | Claude Fable 5.1 alone at `low` | 3.6 points higher | 32% less |
| Claude Fable 5.2 alone at `medium` | Claude Fable 5.1 alone at `medium` | 3.8 points higher | 37% less |
| Claude Fable 5.2 alone at `high` | Claude Fable 5.1 alone at `high` | 6.1 points higher | 21% less |

The rows serve different goals. The first shows delegation lowering spend at a steady score. The second shows that putting Claude Fable 5.2 in the orchestrator seat added cost without a clear score gain on this benchmark, while the third shows it raising the score when it did the work alone.